Users of Lucía's tutoring app occasionally send a question and get back a notice naming one of her functions and a time limit. The question goes unanswered, though the conversation itself stays alive.

Her function is a `UserPromptSubmit` hook callback in the Claude Agent SDK, code that runs in response to that agent event. When a callback on `UserPromptSubmit` or `UserPromptExpansion` exceeds its timeout, Claude Code blocks the prompt with a message naming the hook and the timeout, and the session continues. Before v2.1.208, Claude Code was harsher: it ended the query with `error_during_execution`, so seeing that error after such a timeout points to an older version.

`UserPromptSubmit` has a default timeout of only 30 seconds. Lucía gives her function more room by setting a higher `timeout`, in seconds, on the `HookMatcher` that registers it.